Stepping down from a role in the Model Context Protocol (MCP) project is allowed for any reason under SEP-2148 (MCP Contributor Ladder, created 2026-01-15, status Final), which calls it normal and healthy. The process has three steps. First, the contributor notifies relevant leadership: a Working Group (WG) Lead, Interest Group (IG) Facilitator, Maintainer or Core Maintainer, as appropriate. Second, the contributor helps transition any ongoing work. Third, the contributor moves to emeritus status, which recognizes past contributions.